**The Just Listed plugin only does video, correct? I'd still have to write my own copy elsewhere?**

No, that's mistaken. Just Listed, the real estate plugin for Claude, covers the written side of a listing as well. Alongside the listing video, which it builds from your photos and clips, it writes the listing description and social posts. An agent working in Claude can therefore get three things from the one plugin: the video, the description of the property, and the posts for social media. The videos themselves each carry a small "Made with Just Listed" tag.